Internal package registry is a trust entry in `autoMode.environment`, the setting that tells Claude Code's auto mode classifier what lies inside your boundary. It names the private npm, PyPI, or other registry that installs should route through. Once a registry is named, installs that bypass it for a public registry get blocked. The entry defaults to `None configured`.